**Q: New here. I'm told reading a federation rule from the Claude API needs an "org:admin token." Where does that come from?**

It is an OAuth access token with the `org:admin` scope, and there are two ways to obtain one for the Get Federation Rule endpoint (`GET /v1/organizations/federation_rules/{federation_rule_id}`).

The first way is to log in from the command line and request that scope:

```bash
ant auth login --scope org:admin
```

The second way is to get the token from a workload identity federation rule. A federation rule binds an external OIDC identity to Anthropic and mints OAuth access tokens when its match conditions are evaluated.

Either route is valid as long as the token has the `org:admin` scope. An Admin API key is not a substitute, because this endpoint doesn't accept one.